Study Participation Data is what Anthropic collects when someone takes part in its research studies, surveys, or interviews: responses, study metadata, associated account data and participation metadata. The Supplemental Anthropic Interviewer Privacy Policy states that Anthropic may combine it with other data from the participant's account. The stated purpose of that combination is aggregated analysis.